**Q: Why would MCP call a missing resource "Invalid Params"? My request was well formed; the file just isn't there.**

Look at it from the server's side: the URI is a parameter the client supplied, and it corresponds to no resource. SEP-2164, the Model Context Protocol proposal created on 2026-01-28, reasons that such a URI is semantically an invalid parameter. JSON-RPC already has a standard code for invalid parameters, `-32602`, so the proposal adopted it for resource not found.

Two more points supported the choice. The MCP TypeScript SDK was already returning `-32602` (InvalidParams) in this situation, so the decision matched existing behavior there. It also avoided introducing a custom error code outside the JSON-RPC reserved range.